Rewriting a cached prefix costs 12.5 times what reading it would on one Claude model and 25 times on two others, at list prices. The write side is identical in each case: 1.25x the input price for the 5-minute prompt cache. The read side explains the gap. A read at 0.1x the input price produces the 12.5 multiple, which belongs to Claude Haiku 5.5. A read at 0.05x produces the 25 multiple, which belongs to Claude Sonnet 5.5 and Claude Opus 5.5.